**When the test can't find your files**

Yuki, a data analyst, wrote a Claude Code plugin that summarizes spreadsheets. Her test asks Claude to "summarize the sales file in this folder." That request works in her project folder, but during the test there is no such file.

The cause is how `claude plugin eval` (Claude Code v2.1.269 or later) starts a run. Every run of an eval case begins in an empty working directory, so her project's files aren't sitting there. Whatever the task needs has to be supplied in one of two ways: placed in the prompt itself, or provided by setting up the workspace first.

For a small sample, Yuki can paste the rows into the body of the case's `prompt.md`:

```markdown
Summarize these sales: January 120 units, February 95 units, March 140 units.
```

She then reruns `claude plugin eval .` from the plugin root.